# Architecture brief: storing transcripts from Claude Fable 5.2 and Claude Mythos 5.2

A team wants one transcript store shared by several services, with each conversation free to continue on whichever model or account is handy. Two rules announced at the November 9, 2026 launch limit how far thinking blocks, the thinking content in these models' responses, can travel.

**Across accounts.** Thinking blocks from either model worked only in the account that produced them or in an account linked to it. Record the producing account beside each transcript, and route continuations to that account or a linked one.

**Across models.** No other model read these blocks. When a conversation moved to another model, the API removed them and returned no error. Record the model as well.

**Choosing between the two models.** Both were built for demanding reasoning and long-horizon agentic work, and price did not separate them.

| | Claude Fable 5.2 | Claude Mythos 5.2 |
|---|---|---|
| Model ID | `claude-fable-5-2` | `claude-mythos-5-2` |
| Input, per million tokens | $8 USD | $8 USD |
| Output, per million tokens | $40 USD | $40 USD |
| Data retention | 30 days required | 30 days required |

Neither was available under zero data retention unless Anthropic expressly authorized it. Access was the difference. Claude Mythos 5.2 was limited to organizations verified through Anthropic's verification programs, the Cyber Verification Program being one. Claude Fable 5.2 was offered on the Claude API, Amazon Bedrock (`bedrock-runtime`), Claude Platform on AWS, Claude in Microsoft Foundry, and Claude Models on Google Cloud in both its Anthropic managed and Google managed forms.